**Q: For Zoom webinar reports, each response field matches the endpoint name, so `absentees` comes back as `absentees` and `polls` as `polls`. Yes?**

No. In the usage-reporting guide of the partner-built Zoom plugin (Anthropic's `knowledge-work-plugins` repository), only one of the four matches. All four endpoints sit under `https://api.zoom.us/v2/report/webinars/{webinarId}/`:

| Endpoint | Field read |
|---|---|
| `participants` (panelists plus attendees) | `participants` |
| `absentees` | `registrants` |
| `qa` | `questions` |
| `polls` | `questions` |

The guide wraps each endpoint in its own function and calls the four in parallel:

```javascript
const [participants, absentees, qa, polls] = await Promise.all([
  getWebinarParticipants(webinarId),
  getWebinarAbsentees(webinarId),
  getWebinarQA(webinarId),
  getWebinarPolls(webinarId)
]);
```